**Q: What kinds of type definitions and enums should I expect in the Zoom Video SDK for React Native?**

Three groups are named in the React Native module map, a reference file in the video-sdk skill of the partner-built Zoom plugin for Claude (part of Anthropic's knowledge-work-plugins GitHub repository). Under its "Types and enums" heading, the map starts with join/init config types. Next is an event enum/type map. The third group gathers enums for error, status, permission and resolution values. The module map identifies these by category and gives no individual type or enum names. It treats types and enums as an area distinct from the SDK's core wrapper, which includes `native/ZoomVideoSdk`, and from its helpers.